On the morning a bakery chain's menu-description service goes live on Compute Engine, its sign-in to the Claude API bounces with a `401`. The error type is `authentication_error`, the message reads `Authentication failed`, and nothing in the response says why.

A failed Workload Identity Federation (WIF) exchange, the step that trades a Google identity token for a Claude API access token, can return this opaque response. The deny reason is shown in the Claude Console, on the authentication history page at `platform.claude.com/keys/workload-identity?tab=history`, so the developer looks there first.

On the Google Cloud side, the most common cause is an identity token lacking the `email` claim. Adding `format=full` to the metadata server request makes the token include it:

```text
GET http://metadata.google.internal/computeMetadata/v1/instance/service-accounts/default/identity?audience=https://api.anthropic.com&format=full
Metadata-Flavor: Google
```